Organization-wide settings in Claude Enterprise, such as which groups exist, what each group can reach, where spending caps sit, and how long data is kept, take Owner-level access. That is why Claude Academy aims its rollout course at one reader: the admin, specifically the Owner, who is leading the deployment or helping with it. That course is called "Deploying Claude Enterprise with Confidence," and it takes the Owner through five decisions while the rollout plan is assembled.